The cim-builder skill, from the Investment Banking plugin in Anthropic's anthropics/financial-services repository, gives a standard table of contents for a Confidential Information Memorandum (CIM), with page ranges for all parts except the last:

- I. Executive Summary (2-3 pages)
- II. Company Overview (3-5 pages)
- III. Industry Overview (3-5 pages)
- IV. Growth Opportunities (2-3 pages)
- V. Customers & Sales (3-5 pages)
- VI. Operations (2-3 pages)
- VII. Financial Overview (5-8 pages)
- VIII. Appendix